**How much time should I block between saving storage and turning on EFS?**

*Planning our setup day for Claude on Google Cloud. What tells us we can continue?*

Allow around half an hour, the usual length of Anthropic's check on each bucket and key you saved for Enterprise Frontier Safeguards (EFS, in beta). The signal is the status, which you read with the Python SDK:

```python
project_number = "123456789012"

client = anthropic.Anthropic()

controls = client.beta.organization.providers.google.projects.data_controls.retrieve(
    project_number
)

print(controls)
```

Keep retrieving until every bucket and key shows `active`, and then move on to turning on EFS. If a check fails, correct whatever the response names and save the settings again. The admin token is short-lived, so export it again after a 401.